Per-user Claude Code figures from the Console dashboard or the Claude Code Analytics API, spending caps set at the organization and workspace level, and a Cost page for viewing spend all belong to one way of accessing Claude Code. An organization uses these controls when its developers reach Claude Code through the Claude Console (API).